**What one unpruned ledger cost across 11 agent turns**

A total of $1.7945 was the measured cost of working three claims in one Claude API conversation of 11 turns, with prompt caching enabled and nothing cleared from context. The context held 13,239 tokens at first, jumped to 148,483 on the second turn when a 5,000-row claims ledger arrived as a tool result, and ended at 154,510. These figures came from the baseline run labeled "unmanaged" in the Claude Cookbook's cost optimization notebook of August 9, 2026.